Stop-reason handling is part of the agentic loop that the Claude Cookbook's Python notebook builds around its zoom tool, the tool that returns magnified crops of an image region to Claude. Its purpose is to keep long, thinking-heavy turns from silently truncating. The notebook, which runs on claude-fable-5, teaches this handling as part of running the loop in which zoom calls and crops are exchanged until Claude answers.